**Request settings for the inventory agent**

*Which model, token limit and thinking options does Anthropic's inventory agent tutorial use? And why is there a `display` key?*

The Python SDK request to the Claude API uses `claude-opus-5-6`, a `max_tokens` of 16000 and adaptive thinking:

```python
response = client.messages.create(
    model="claude-opus-5-6",
    max_tokens=16000,
    thinking={"type": "adaptive", "display": "summarized"},
    system=SYSTEM,
    tools=[get_record],
    messages=messages,
)
```

`SYSTEM` is the system prompt string, `get_record` is the tool definition and `messages` is the conversation history. Within the `thinking` object, `"type": "adaptive"` selects adaptive thinking. The `display` key is set to `"summarized"` because the agent prints its reasoning to the console, and that value gives the thinking blocks text to print.